**Maximum sizes for `scope` and `aud_tenant`**

`scope` on a `wag` credential takes OAuth scope values separated by spaces, capped at 512 characters and 16 values, and scopes that Anthropic reserves are excluded. `aud_tenant`, the identifier of your account on the authorization server, takes at most 256 characters of printable ASCII without spaces. Both fields are optional and belong to workload authorization grants, a beta feature of Claude Managed Agents.